An online shop owner linked Claude to an inventory service last week by pasting in its URL. Claude keeps asking for permission to run tools, and he has started approving the prompts without reading them. He is tempted to click **Always allow** so they stop.

His link is a custom connector to a remote MCP (Model Context Protocol) server. It is unverified, and its tools can create, modify, or delete data and act on his behalf. While using such a connector, he should do three things:

- Monitor what Claude does and look for unintended effects, such as a stock count he didn't mean to change.
- Read each tool approval request carefully before accepting it.
- Choose **Always allow** only when the server is one he trusts.

If he doubts the inventory service, reviewing each request is the right choice.